**The federation rule already belongs to my organization, so surely I can skip `ANTHROPIC_ORGANIZATION_ID`?**

You can't, unless a profile is active. To run a Workload Identity Federation exchange from the environment alone, the Anthropic SDK needs three inputs:

- `ANTHROPIC_FEDERATION_RULE_ID`: the `fdrl_...` ID of the rule to evaluate.
- `ANTHROPIC_ORGANIZATION_ID`: your Anthropic organization's UUID.
- An identity token (the JWT from your identity provider), given either literally in `ANTHROPIC_IDENTITY_TOKEN` or as a path in `ANTHROPIC_IDENTITY_TOKEN_FILE`.

Leave any one of them unset with no active profile, and the SDK reports missing credentials instead of exchanging the token. There are two fixes: set all three, or configure a profile.